**Q: Doesn't the "Review Critical Files" example for Claude Code Action just reuse the prompt and tools of the general auto-review?**

No, both differ. In the Claude Code Action solutions guide, the path-filtered "Review Critical Files" workflow tells Claude that the pull request modifies critical authentication or API files and asks for a security-focused review with emphasis on four areas: authentication and authorization flows, input validation and sanitization, SQL injection or XSS vulnerabilities, and API security best practices. The prompt asks for detailed security findings to be posted as PR comments.

Its tool list is also shorter, with two entries:

```yaml
claude_args: |
  --allowedTools "mcp__github_inline_comment__create_inline_comment,Bash(gh pr comment:*)"
```

The general auto-review examples additionally allow `Bash(gh pr diff:*)` and `Bash(gh pr view:*)`.